**Two limits on deferring tools**

Tools in a Claude API request can be left for tool search to load by marking them `defer_loading: true`, within two limits. First, some tool has to remain non-deferred. Second, the tool search tool itself never gets the flag. A request in which all tools are deferred is rejected, and taking `defer_loading` off at least one of them makes it valid on this point. The message returned for that mistake is `At least one tool must have defer_loading=false`.